# Four clocks in the life of a Claude Platform OAuth billing connection

Every credential in Claude Platform OAuth expires on its own schedule. The service is in beta and might not be suitable for production use. The stages below follow a `billing:attribution` connection, which lets an app bill a customer's Claude organization.

**First clock: 10 minutes.** The pushed authorization request (PAR) endpoint hands back a `request_uri`. It can be used once and lasts 10 minutes.

**Second clock: 5 minutes.** After approval, the callback carries an authorization code, also single use. The app has 5 minutes to post it to `https://auth.claude.com/v1/oauth/token` with `grant_type=authorization_code`, the `code`, the `redirect_uri` from the authorization request, the PKCE `code_verifier`, and client authentication (`client_id`, `client_assertion_type`, `client_assertion`).

**Third clock: up to 1 hour.** The response contains `access_token`, `token_type` (`Bearer`), `scope`, and `expires_in`, a count of seconds that never exceeds `3600`. The `scope` field reads `workspace:inference` whatever the app requested.

**Fourth clock: up to 1 year.** This clock exists only if the customer approved `offline_access`, the scope that adds a refresh token and that a billing connection accepts only alongside `billing:attribution`. Without that approval, the response has neither `refresh_token` nor `refresh_token_expires_in`. The year starts at the code exchange.

To get a new access token, the app posts `grant_type=refresh_token`, the `refresh_token`, and client authentication, leaving out `scope`, which a billing connection forbids on a refresh. The token it sent is then spent, and the response supplies a replacement. Refreshing does not push back the one-year limit.

The hour and the year are upper bounds. When a response includes `expires_in` or `refresh_token_expires_in`, the app takes the lifetime from that field.